**Do shell failures and file-edit failures need separate error payloads when I reply to Claude?**

*I've got the bash tool and the text editor tool in one agent and was about to design two formats.*

One format serves both tools in the Claude API. When your code cannot complete the action in a `tool_use` block, answer with a `tool_result` of this shape:

```json
{"type": "tool_result", "tool_use_id": "...", "content": "<error text>", "is_error": true}
```

`tool_use_id` identifies the call that failed, `content` holds the error text, and `is_error` marks the result as a failure so that Claude can recover. A single helper can therefore report a shell command that hit your timeout as well as a `str_replace` edit that matched zero times or more than once.